# How to connect and authorize MCP servers from the Claude Code command line

Claude Code configures Model Context Protocol (MCP) servers through the `claude mcp` command. The steps below cover adding a remote server, signing in to it, and signing out, all from a shell.

**1. Add a remote server as a claude.ai connector.** The `--web` flag adds the server to your claude.ai account as a connector:

```bash
claude mcp add --web notion https://mcp.notion.com/mcp
```

The terminal only begins the process. Claude Code sends you to claude.ai, where you finish adding the connector. This form needs Claude Code v2.1.330 or later, and on Team and Enterprise plans the minimum is v2.1.332.

**2. Authorize a configured server.** To complete a server's OAuth flow without opening the interactive `/mcp` panel, pass the server's name to `login`:

```bash
claude mcp login sentry
```

The command handles HTTP servers, SSE servers and claude.ai connector servers.

**3. Adjust for SSH.** On a remote machine, add `--no-browser` so that Claude Code prints the authorization URL and does not open a browser:

```bash
claude mcp login sentry --no-browser
```

If the server uses HTTP or SSE, take the redirect URL and paste it back at the terminal prompt. That paste-back step is the one for HTTP and SSE servers; a claude.ai connector has its own steps for authorizing again from the shell.

**4. Sign out.** When the stored OAuth credentials for a server should be cleared, run:

```bash
claude mcp logout sentry
```